**Q: What does the `main.py` in the buddy bundle do? Does it start Bluetooth?**

It doesn't touch Bluetooth Low Energy (BLE) at all. The `main.py` in the bundle installed by the m5-onboard skill, part of Anthropic's cwc-makers plugin, lives at `/flash/` on the device. It takes over the boot flow and shows a simple menu over the apps in `/flash/apps/`.

Because the launcher never uses BLE itself, the BLE controller stays pristine for whichever app the user picks. According to the skill, this matters on the Cardputer-Adv, where UIFlow's default boot setting starts a background pairing advertise that wedges the NimBLE controller.